**Checking the runtime before installing a local MCP server**

Version 24 is the minimum Node.js release that the MCP (Model Context Protocol) Filesystem Server accepts, so a Claude Desktop user should check the installed version before configuring that server. One command in a terminal or command prompt shows it:

```bash
node --version
```

A machine without Node.js can get it from nodejs.org, where the Long Term Support (LTS) version is the recommended choice for stability. Many MCP servers other than the Filesystem Server also need Node.js to run.